Accepting Anthropic's Business Associate Agreement (BAA) does not bring every Claude Enterprise feature under it. Core chat features such as Chat and Research are eligible, while certain features currently in beta are left out. Among the betas without BAA coverage are Claude Docs, Claude Slides and Claude Design.